`anthropic-beta: thinking-binding-controls-2026-08-01` works in two modes on the Claude Messages API, both tied to preserved thinking, the check that a replayed `thinking` block still matches the system prompt, tools and messages that preceded it. On its own, this beta header does not turn enforcement on and does not alter the model's input. If the request gets no error, every block that failed the check appears as a `thinking_mismatch_allowed` entry in `input_transformations`. Combined with the body field `thinking.block_binding.prefix_mismatch_behavior`, the header makes that one request subject to enforcement.